The engineer behind a recipe-planning app avoids the SDK's automatic tool loop because she assumes it runs start to finish out of sight. She wants to see what Claude is asking for on each turn and adjust things along the way, so she has started hand-writing the loop.

The Claude SDK tool runner (beta; Python, TypeScript, Java, Go, Ruby, PHP and C#) is open to that kind of control. Each iteration yields the assistant message before the tools run and lets her code intervene. The hooks cover error interception, modifying a tool result, per-turn retries and parameter changes, so many control needs are met without a manual loop. These hooks are SDK helper features, not separate API parameters, so she uses them through the runner in her language rather than through request fields. Human approval, custom logging and conditional execution still favor the manual loop.